A security reviewer was skimming a teammate's clone of a public Anthropic repository when she opened a file that read like a real outage chat. Named engineers were discussing integration tests that had silently stopped running. She wanted to know whether someone's internal incident had been published by mistake.

It had not. The file was `test-fixtures/corpus/threads/INC-2004.md` in the anthropics/oncall-kit GitHub repository, which includes fictional incident threads as test fixtures in that directory. The heading says so directly:

```
# INC-2004 — 2026-05-18 (FICTIONAL — test fixture)
```

Jordan Lee, Priya Shah, the date 2026-05-18, the over-matching skip filter and the revert that fixed it are all made-up sample data. She confirmed this by checking two things: the path under `test-fixtures/corpus/threads/` and the "FICTIONAL — test fixture" label at the top of the file.